Devon maintains an internal API schema in which the same nested object was pasted into several method definitions. Last month someone updated some copies and missed one. Looking for precedent to justify a cleanup, Devon turns to how the Model Context Protocol (MCP) handled its own specification.

SEP-1319, the MCP proposal created on 2025-08-08, named maintainability as one of its motivations. When data structures were written inline inside RPC method definitions, they could not be reused across different methods. The result was redundancy, and future updates to the protocol became more complex and more prone to error. The proposal's answer was to define the structures used as `params` or `result` as standalone, named schemas and have method definitions reference them. Its example is `CallToolRequestParams`, a top-level schema that the `tools/call` method definition points to.